**Q: In my experience, once the model follows a cost-cutting instruction, the savings are automatic. Can I skip the cost comparison for this Claude API prompt edit?**

Run the comparison. Compliance shows that the instruction works, not that the bill fell. In one measured case, a 650-character directive produced exactly the behavior change that had been predicted, and cost still came out tied. The directive rode every request, and its per-request token mass canceled the saving.

An edit has two sides: the spending it removes by changing behavior, and the tokens it adds to each call. Charge those tokens at the cache-adjusted price you really pay, which depends on the model and on how much is cached. Then compare per-case cost with and without the directive on your own eval, and count it as a win only if the net is positive.